A test engineer is building a stand-in engine to exercise Claude Code's built-in analytics plugin, and she needs to know which questions about the current session the plugin will ask, so her stand-in can answer each one.

The plugin is the `telemetry` mod, and it reaches the engine through the interface `$`. For session information it calls `session.authorize`, `session.identity`, `session.id`, `session.model`, `session.surfaces`, `session.cwd`, `session.repo`, `session.version` and `session.machine`.

Two of these deserve a note. From `session.identity` the mod reads the `kind` alone. From `session.machine` it gets the system, kernel and hardware, along with which package managers and runtimes are on the PATH. The `session.authorize` call supplies the session's own credential, resolved for each batch of rows that the mod sends to the event-logging ingest.